**If a tool call through our MCP tunnel returns something it shouldn't, is that on Anthropic or on us?**

It's on your organization. With a Claude Enterprise MCP tunnel, which carries requests from Anthropic to MCP servers in your network, the organization is responsible for all content and traffic that transits the tunnel.

Two of your duties bear directly on what a tool call can do. First, require OAuth sign-in on every MCP server. The tunnel doesn't authenticate to your servers, and Claude can call a route on behalf of any member, so limits on who uses a server have to be set on that server. Second, give each server only the tools that its purpose requires. A server meant for searching documentation, for example, should offer just the tools needed for that job.